**Q: What should I do about the default trigger words in Launch Radar if they don't fit our product?**

Retune them before the first run. The trigger keyword list used by Launch Radar in anthropics/claude-for-legal lives in the `launch-watcher` system prompt, and the README calls it opinionated; it includes COPPA, HIPAA and AI vendor names, among others. The advice is to delete categories that don't apply to your product, add domain-specific terms such as FedRAMP, PCI, HITRUST, TCPA or biometrics, and retune severity thresholds against your risk calibration table. Re-deploy after making changes. If your product surface doesn't match the defaults and you skip this work, the README warns, the memo will miss the cases it was built to catch.